**Q: Suppose Claude wants calendar listings for two different dates at once. How does it tell which answer belongs to which lookup?**

The IDs do the pairing. Each `tool_use` block in a Claude API response has its own unique `id`, and each `tool_result` block you return carries a `tool_use_id` equal to the `id` of the call it answers. Run all of the requested calls, then send every result back together in a single user message. In Python, with `call_a` and `call_b` as the two `tool_use` blocks and `result_a` and `result_b` as their outputs:

```python
messages.append({"role": "user", "content": [
    {"type": "tool_result", "tool_use_id": call_a.id, "content": json.dumps(result_a)},
    {"type": "tool_result", "tool_use_id": call_b.id, "content": json.dumps(result_b)},
]})
```

Append Claude's own response to `messages` as the assistant turn before this one.